**`/.well-known/mcp-registry-auth`: required status code**

`/.well-known/mcp-registry-auth` is the path on a publisher's domain that the official MCP Registry (in preview) fetches during `mcp-publisher login http`. It has to respond with `200 OK`. Redirects are not followed by the Registry, which means every `3xx` status ends in failed verification. A `301` or `302` pointing to a different host or a different path is a typical case. The file must be served directly at that path on the domain.